**Does an agent assembled in the Claude Console fall under different data handling terms than one created through the API?**

No. An agent built in the Console is a Claude Managed Agents agent, so the data handling status of Managed Agents (a beta feature) applies to it. Two points define that status. First, Managed Agents is not eligible for HIPAA, and this covers every Managed Agents sub-feature, which leaves no part of the feature carved out. Second, it is not eligible for zero data retention (ZDR). The ZDR rule has exactly one exception, namely self-hosted Managed Agents under Legacy ZDR. That exception concerns ZDR alone and does not change the HIPAA status.